**Q: I came across something called Cora in the Claude Marketplace. What is it for?**

Cora is a plugin listed in the Claude Marketplace for working with a company's customer data from inside Claude. Its listing says that connecting Cora will "bring your entire customer operation into Claude," and it sums up the purpose in three short lines: "Query all your customer data. Prep for every meeting. Run agents that do the work." In practice, that covers asking questions about accounts, producing material ahead of customer meetings, and setting up Cora agents that carry out tasks themselves. The listing page has an "Add to Claude" link for adding the plugin.